**`bundle add anthropic`, `bundle update anthropic` and OpenTelemetry**

`bundle add anthropic` and `bundle update anthropic` are alternatives when setting up OpenTelemetry tracing with the Anthropic Ruby SDK. The first suits a `Gemfile` that doesn't list the gem yet:

```bash
bundle add anthropic
```

The second suits a `Gemfile` that lists it already:

```bash
bundle update anthropic
```

An application not yet using the OpenTelemetry SDK also installs it with a console exporter for printing spans:

```bash
bundle add opentelemetry-sdk
```